**Q: If I set my brand look once in Claude for Small Business, the documents it makes follow it automatically, right?**

Right. The `brand-style` skill in the Claude for Small Business plugin sets the owner's brand look and output preferences, and it also updates them when they change. Every page and document that the plugin produces then follows those settings automatically. One way to give it your brand is to paste a link to your website, from which the skill captures the look.